**Can one Claude Tag federated connection go in several bundles?**

It depends on the connection type. In Claude Tag's federated agent access, a gateway (a service you run that verifies Claude's identity token and forwards requests to your internal systems) can be added to more than one bundle. An AWS role or an authorization server is connected in one bundle only.

A bundle holds connections and determines where they apply in Slack. So if several channels need the same AWS role or the same OAuth 2.0 authorization server, apply its single bundle to all of those places, because you can't reach them by adding that connection to a second bundle.